**Q: I'm browsing Anthropic's knowledge-work-plugins repo and saw a code review skill. What does it actually look at?**

The code-review skill belongs to the Engineering plugin in Anthropic's GitHub repository anthropics/knowledge-work-plugins, and it is defined in the file `engineering/skills/code-review/SKILL.md`. It has Claude review code changes through a structured lens with four dimensions: security, performance, correctness and maintainability. Each dimension carries its own list of things to check, such as SQL injection under security, N+1 queries under performance, race conditions under correctness and naming clarity under maintainability. The Engineering plugin is primarily designed for Cowork, Anthropic's agentic desktop application, though it also works in Claude Code.